**Managed Agents deployments: archive is offered, delete is not listed**

A Managed Agents deployment can be archived from the Anthropic Python SDK (beta) with a POST to `/v1/deployments/{deployment_id}/archive`, whereas a delete call for deployments does not appear among the SDK's methods. New deployments come from POST `/v1/deployments`, and changes go by POST to `/v1/deployments/{deployment_id}`. Deployments can also be fetched singly or listed, and they are typed `BetaManagedAgentsDeployment`. These operations are `archive`, `create`, `update`, `retrieve` and `list` on `client.beta.deployments`.

```python
# client: Anthropic Python SDK client
deployment = client.beta.deployments.archive(deployment_id)
```